**Q: I run Claude for Legal in Claude Code, so everything's in my terminal. Where does a dashboard end up, and do I have to open a browser to see anything?**

The dashboard template in Anthropic's claude-for-legal repository tells Claude to write the same HTML file used for Cowork and Claude Desktop to the plugin's outputs folder:

```
~/.claude/plugins/config/claude-for-legal/<plugin>/outputs/dashboard-<topic>-<date>.html
```

Claude is then to tell you to open it, with `open <path>` on macOS or in your browser. A browser isn't needed for the overview, because the template also calls for a markdown version with Unicode block charts for the summary stats. Its reason is that some users are in a terminal and won't open a browser. The sample bars look like this:

```
🔴 ███ 3  🟠 ████████ 8  🟡 ███████████████ 15  🟢 ██████████████ 14
```